To see which permission policy governs web_fetch tool execution for a Managed Agents agent on Amazon Bedrock, a Terraform configuration can read the agent through the Anthropic Terraform provider's `anthropic_beta_bedrock_agent` data source. The policy's three nested attributes, `always_allow`, `always_ask` and `auto`, carry no documented fields of their own. They appear under the read-only path `tools.agent_toolset_20260401.configs.web_fetch.permission_policy`.